**Q: Our candidate met the bar on everything. Under the job-post-builder skill's approach, how should the team frame the final call?**

The job-post-builder skill in Anthropic's small-business plugin addresses this in its Debrief Guide, the short set of instructions for running the post-interview discussion. Its decision framework asks the team, "Would we be excited to have this person on the team?" and not just "Did they clear the bar?"

The words "not just" keep the bar in the picture: the skill's 1–5 rubric labels a 3 as "Meets bar". Clearing it is one question, though, and the guide has the team go on to ask whether it would be excited to have the person join.